Suppose a developer sends several chart images and a long written report in one synchronous Messages API call and wants a text analysis back. The model needs to accept text and images, and the work has to fit a 1M-token context window and a 128K-token output cap. Those are the specifications of Claude Opus 5, the legacy model `claude-opus-5`, which produces text only.